An HTTP 400 response to a skill version upload on the Claude API can carry one of several codes in `error.details.error_code`. Two of them begin with `cmek_key`: `cmek_key_disabled` and `cmek_key_network_blocked`. The other three are `organization_on_hold`, `storage_quota_exceeded` and `claude_code_key_creator_not_member`. Together these five are the status 400 codes listed for the beta Create Skill Version endpoint, `POST /v1/skills/{skill_id}/versions`, in addition to the API's general HTTP errors.